One container image, one HTTP interface and unchanged agent code can carry a Claude Agent SDK agent across three hosting tiers. For the dev loop and internal tools, the choice is Docker, run locally or on a single VM. For managed serverless with a URL that scales to zero, it is Modal. For multi-tenant deployment in your own cluster, it is Kubernetes. The Claude Cookbooks demonstrate this with the research agent from recipe 00, in recipe 07, "Hosting Your Agent" (`07_Hosting_the_agent.ipynb`, with code in `hosting/`).